`anthropic.advisor` is the name of the thread that Claude Managed Agents (beta) spawns for each advisor consultation. The thread terminates itself when done, and its advice reaches the primary thread as an `agent.thread_message_received` event. The reserved name appears in the `agent_name` field on the thread's lifecycle events and in `from_agent_name` on the event that delivers the advice.